While tidying a chess-coaching app, a developer wants to write the `effort` setting out explicitly instead of leaving it implied, and also to have the model work harder on one tricky position. Will either change throw away the cached conversation?

On the Claude API, setting `effort` explicitly to the model's default equals omitting it, so the prompt cache is unaffected. Changing top-level `effort` to a different value between requests is another matter: treat that as starting the cache over.

For the tricky position, a per-message effort change keeps the cache, under a double condition. The model must accept it, and so must the `thinking` setting that the code sends. If either does not, the request returns a 400. Check the Per-message Effort documentation for the supported models and settings before shipping.